Teams on Claude Platform on AWS and teams on the Claude API see the same availability when they want to host the sandbox for their agent sessions themselves: beta, for all models. Both platforms offer prebuilt self-hosted workers, which are ready-made processes that take queued sessions and carry out the tool calls for them. The API that provides this support on both platforms is the Managed Agents API, part of Claude Managed Agents.